An office manager has Claude file a stack of supplier invoices into SharePoint through Claude Desktop's local Microsoft 365 connector, and she is tired of confirming every upload. In Claude Desktop 20.12914.0 or later, the approval prompt lets her approve a write tool (a tool that changes something in Microsoft 365, such as `sharepoint_upload_file`) for more than one call.

Eleven tools never offer such a lasting approval: `outlook_delete_event`, `outlook_respond_to_event`, `outlook_set_vacation`, and the eight send tools, which are `outlook_send_mail`, `outlook_send_draft`, `outlook_forward_mail`, `outlook_create_event`, `outlook_update_event`, `teams_send_chat_message`, `teams_send_channel_message`, and `teams_reply_channel_message`.

The convenience has a cost. Once she gives a lasting approval, text that Claude reads, such as an email, can lead Claude to use that tool again with nobody asked.